Upscaling a video with QuickDesign's command-line tool means choosing between two providers, Topaz and ByteDance, written as `topaz` or `bytedance` after `--provider`. The source clip is passed with `--video <url>`, and `--factor`, `--wait` and `-o path` are optional. Once a job is running, `upscale-wait` resumes polling on it, `upscale-status` gives a one-shot check, and `upscale-history` lists such jobs. In the QuickDesign CLI (`@quickdesign/cli`), the command that starts the job is `quickdesign video upscale`.